The Compliance API's `Invalid claude_gen_file_id format` bug, a 400 error that the generated-file download and metadata endpoints returned for `claude_file_` IDs until December 11, 2026, has two recovery paths. If you kept the rejected IDs, retry them. If you didn't keep them, export the chats again and download whichever files you lack. An integration that sends these IDs to the file endpoints needs no changes.